`${CLAUDE_PLUGIN_DATA}` is a variable in Claude Code plugins that points to one folder per plugin, shared by all projects. That folder survives plugin updates. `${CLAUDE_PLUGIN_ROOT}` does not survive them, so data should not be stored there. The plugin-dev toolkit's example runs a server script from the root and keeps its database in the data folder:

```json
"args": ["${CLAUDE_PLUGIN_ROOT}/servers/local-db.js", "--db-path", "${CLAUDE_PLUGIN_DATA}/data.db"]
```